**Review comments on a draft rollout plan for the AI-native SDLC**

An engineering lead drafted a plan based on Claude Academy's AI-native SDLC playbook, which describes a software development lifecycle (SDLC) supported by Claude. A reviewer commented on five lines.

> "All six stages must switch over together."

The playbook's plays are modular. We are free to prioritize one stage now and others later, according to what we need.

> "Analysts write the spec, and designers then work from it."

That describes traditional Design. The AI-native stage compresses requirements and design into one working session with an agent, guided by standards that are encoded as skills, with versioning in Git.

> "AI writes the code, engineers handwrite the tests, and we document afterward."

Two corrections apply. In AI-native Build, AI generates the tests as well as the code. Writing documentation after the main development is the traditional pattern, whereas the AI-native stage keeps institutional knowledge in versioned, machine-readable CLAUDE.md files and skills.

> "QA signs off at the end of each stage."

Gates at stage boundaries are traditional Test. The AI-native alternative is continuous evals, meaning evaluations woven through implementation.

> "Agents take over all code review."

This overshoots. AI-native Deploy replaces human review of every line with layers of agentic review, but regulated and critical code is still reviewed by humans. Please add that exception.

**Verdict:** revise. The Design, Build and Test lines fall short of the AI-native column, which is acceptable for stages we choose to defer, provided that the plan labels them that way.